Claude for Outlook can be managed by an organization's administrator, and in that case the user is given no option to remove the add-in. A person who follows the removal steps for their Outlook client and finds nothing to select should ask the administrator to remove it for them.